The fast decision tree in the Zoom plugin's Video SDK Android runbook links three symptoms to their causes:

- Join fails immediately: an invalid or expired token, or a session field mismatch.
- Media state stuck: a listener binding/order issue, or a permission/device problem.
- Inconsistent behavior after an update: a wrapper/native SDK version mismatch.

It is step 7 of the runbook, which is part of the partner-built Zoom plugin in Anthropic's `anthropics/knowledge-work-plugins` GitHub repository.